A department head at a property management firm learns that two leasing agents have set their overnight Claude jobs to run without any confirmation prompts. She has sent reminder emails asking people not to pick that option, and new hires keep missing them.

On Claude Team and Enterprise plans, an organization setting replaces the reminders. The option that the agents chose is **Skip all approvals**, which users can select for scheduled tasks and for Claude's built-in browser, the browser inside the Claude desktop app. To stop users from choosing it, the firm goes to **Organization settings > Capabilities** (`https://claude.ai/admin-settings/capabilities`) and turns off the **Allow "Skip all approvals" mode** setting. With that setting off, users can no longer choose **Skip all approvals** for scheduled tasks or for the built-in browser.